`.allowed_hosts([...])` is where a Rust program lists the hosts that an agent needs under limited networking in Claude Managed Agents (beta). It is called on a `BetaLimitedNetworkParams` value, which starts from `BetaLimitedNetworkParams::new()`. The finished value becomes part of the environment's cloud configuration through `BetaCloudConfigParams::new().networking(...)`.

```rust
use anthropic::types::beta::environments::{BetaCloudConfigParams, BetaLimitedNetworkParams};

// Add the hosts the agent needs with .allowed_hosts([...])
let network = BetaLimitedNetworkParams::new();
let config = BetaCloudConfigParams::new().networking(network);
```

Both types belong to the `anthropic` crate's environments module.